**Q: I work in a legal department and I'm new to all this. Do companies expect agents to change functions like mine much?**

Fewer do than for other functions. In the 2026 State of AI Agents Report on claude.com, legal and compliance was the area least often expected to see the biggest impact from AI agents over the next 12 months, named by 20% of respondents. The other functions in the lower half of the ranking were finance and accounting at 41%, HR and recruiting at 39%, and education and training at 36%. The leading area, software development, was chosen by 57%. The question asked where respondents expected the biggest impact, so the figures reflect relative expectations across functions.